**Q: With the Anthropic Go SDK I pass `tunnelID` to `Certificates.New` and `Certificates.List`. Same thing for `Get` and `Archive`, right?**

No. In the beta `client.Beta.Tunnels.Certificates` service, `Get` and `Archive` take the certificate ID as their positional string argument, even though their URL paths contain both IDs. Only `New` and `List` take `tunnelID` in that position. Both IDs are plain strings, so passing the wrong one still compiles. The signatures are:

```go
client.Beta.Tunnels.Certificates.Get(ctx context.Context, certificateID string, params anthropic.BetaTunnelCertificateGetParams) (*anthropic.BetaTunnelCertificate, error)

client.Beta.Tunnels.Certificates.Archive(ctx context.Context, certificateID string, params anthropic.BetaTunnelCertificateArchiveParams) (*anthropic.BetaTunnelCertificate, error)
```

`Get` calls GET /v1/tunnels/{tunnel_id}/certificates/{certificate_id}, and `Archive` calls POST /v1/tunnels/{tunnel_id}/certificates/{certificate_id}/archive. Each returns `*anthropic.BetaTunnelCertificate` and an error.